**Timeline: one person, two devices, and which token still counts**

A notes app offers signing in with Claude, a Beta Service whose behavior can change. It requests `openid offline_access` and no scopes beyond the sign-in scopes. Because of `offline_access`, a sign-in creates a sign-in connection between the person and the app, and the token response includes a refresh token.

**Monday, laptop.** Priya signs in. The app keys her account on `sub`, the identifier for her Claude account within this app.

**Tuesday, laptop.** The app refreshes. Since the scopes include `openid`, an ID token comes back, and its `sub` equals Monday's, so the app knows it is still Priya.

**Wednesday, phone.** Priya signs in again with the same scopes. The laptop's refresh token stops working at this code exchange, and its access token follows within a few minutes.

**Thursday, laptop.** A refresh fails with `invalid_grant`, which means the refresh token has expired or is no longer valid. The remedy is a new sign-in. Other refresh errors need other fixes: `invalid_scope` calls for dropping `scope` or listing only approved scopes, and `invalid_client` calls for checking the client assertion and the **Offline access** setting on the app's **Permissions** tab.

**Friday.** Priya asks to disconnect without having signed in on the laptop again. Revoking the laptop's token wouldn't do it, because a token issued before her latest `offline_access` sign-in doesn't end the connection. The app has to send the newest refresh token, here the one from the phone's sign-in or its latest replacement, or the access token issued alongside it. That ends the connection with all of its access and refresh tokens.

Had the app never requested `offline_access`, there would be no connection to end. Revoking an access token would end that one token, and `revoked_connection_ids` in the response would be empty.